# Claude Code Security webhooks in the Compliance API activity feed

The Claude Compliance API lists an organization's compliance activities at `GET /v1/compliance/activities`, and each record has a type that says what happened. Four types follow the life of a Claude Code Security outbound webhook:

| Activity type | What happened |
|---|---|
| `claude_code_security_webhook_created` | A webhook was created |
| `claude_code_security_webhook_updated` | A webhook was updated |
| `claude_code_security_webhook_secret_updated` | Its signing secret was rotated |
| `claude_code_security_webhook_deleted` | A webhook was deleted |

All four require an `actor` and a `webhook_id`, and all four may carry `scan_project_id`, which is optional and nullable.

The creation record is the richest of the group. Besides `webhook_id`, which is the webhook's tagged ID, it requires a `url`. Its `scan_project_id` holds the tagged ID of the scan project, and it is null when the webhook is organization-wide.

Creation records can also include `scope`, which states which scan projects in the webhook's workspace it covers. The value `"single_project"` means the one project named in `scan_project_id`, whether that project is shared or private. With `"organization_shared_projects"`, any project is covered for as long as it is shared with the organization. The widest setting, `"all"`, takes in any project, shared or private. A fourth value, `"unspecified"`, can also appear.

Two cautions apply to `scope`. The field is optional and is absent from records written before it was introduced, so an older creation record may not state its coverage. The setting itself is also permanent: once a webhook has been created, its scope can't be changed.